**Q: I thought Claude Code was terminal-only. Half my team lives in VS Code and the rest use JetBrains IDEs. Are they out of luck?**

No, Claude Code isn't limited to the terminal. Your VS Code users can install the Claude Code extension for VS Code, and your JetBrains users can install the JetBrains plugin. Both give the same features, embedded in the editor, so nobody has to leave the environment they already work in. The documentation for each is on the Claude Code docs site: code.claude.com/docs/en/vs-code covers the extension and code.claude.com/docs/en/jetbrains covers the plugin. Claude Code ships often, so look at those pages for version-specific details before you send instructions to the team.